The task-time equation approximates the wall-clock time of a task built on the Claude API:

> task time = calls × time to first token + output tokens ÷ output speed + everything else

Time to first token is the delay before each response starts, and it is multiplied by the number of calls. Output tokens divided by output speed, in tokens per second, gives the time during which output arrives. The last term holds what happens outside the model.